Each Monday, Priya's market research team receives a finished briefing that nobody on staff wrote or checked along the way. Priya likes the hours saved, but she asks a colleague what would happen if someone tricked the software producing it.

Anthropic's guide "Zero Trust for AI Agents" describes this trade. AI agents, systems that carry out multi-step work with some autonomy, execute operations without human initiation or approval at each step. The guide's own example is close to hers: an agent researching a topic might search the web, synthesize information, and produce a report without human review. It then gives the cost: "This efficiency also means a manipulated agent can cause harm at machine speed." The missing human checkpoints that make Priya's briefing fast are the same ones that would be missing if the agent were manipulated.